`lessons.md` is where Anthropic's On-Call Kit records learning: every resolved incident appends to it, and recurring patterns get promoted into reference files by pull request. The kit's `handoff` skill, a markdown instruction file for Claude, covers the Monday morning handoff. That handoff is triage-ready and has three parts: what happened, what it means and what you should do.